Free cost levers, in Claude API cost optimization, are changes that reduce spend while leaving output quality untouched. For unattended agent work such as evaluation runs, backfills and scheduled jobs, they have a ranking: prompt caching is the largest, and batch processing comes second. Batch processing takes 50% off all tokens in a request, cache reads and writes included, and returns results asynchronously. The ranking has an exception on Claude Platform: Managed Agents sessions have no access to batch processing.